**Memory tool: two levels of data caution**

The Claude API memory tool, which persists files in `/memories` between sessions, treats two kinds of sensitive data differently. Secrets are banned outright: API keys, passwords, tokens and the like are never to be stored in memory files. Personally identifiable information (PII) calls for caution, and a developer should check data privacy regulations (GDPR, CCPA) before persisting user data. Since the tool is client-side, the storage that would hold such data is under the control of the developer's implementation.